Voice mode is partly covered by Inference hooks, the Claude Enterprise feature for allowing or denying requests through an organization's AI security server. Prompts and tool calls in voice mode are sent to the endpoint, but a small share of tool calls isn't, so Inference hooks shouldn't be the only control for voice. After a denial, the voice call usually ends with a general error message, and the server's deny reason isn't shown.